Finding out what is playing on Sonos speakers anywhere in the home is possible without leaving a Claude conversation. Two tool names relate to this view of the system: `get_now_playing`, named for current playback, and `get_households_and_groups_and_players`, named for the households, groups and players it looks up. Both are listed among the tools of the Sonos plugin on its page in the Claude marketplace.